Sam runs operations scripts for a small publisher. AWS credentials are configured, the client object exists, and the question is written, yet Sam can't tell which call actually delivers it to Claude.

On Amazon Bedrock, the call is the `converse` method of the boto3 Bedrock Runtime client in Python. It takes `modelId`, which says what to run, and `messages`, a list of messages:

```python
import boto3

client = boto3.client("bedrock-runtime", region_name="us-west-2")
model_id = "us.anthropic.claude-haiku-4-5-20251001-v1:0"
user_message = {"role": "user", "content": [{"text": "What's 1+1?"}]}

response = client.converse(
    modelId=model_id,
    messages=[user_message]
)
```

The `model_id` above is the inference profile ID for Claude Haiku 4.5, so AWS routes the request to a region hosting that model. A single message still goes inside a list. The returned `response` includes plenty of metadata, and Sam reads the generated text from `response["output"]["message"]["content"][0]["text"]`.